**I always figured moderation with Claude has to be allow or block. Is there any middle ground, such as sending borderline posts to a person?**

Yes, the decision does not have to be binary. When you use Claude for content moderation, you can prompt it to assign a risk level, such as 0 (no risk), 1 (low), 2 (medium) or 3 (high). Your larger system then acts on that number, either filtering content automatically or flagging comments for human review. Having several levels lets you adjust how aggressive the moderation is. One possible policy blocks high-risk queries automatically and sends users who accumulate many medium-risk queries to a human reviewer.